**Is `is_error: false` harmless next to a status?**

It isn't allowed. The Claude API forbids one `tool_result` block from holding both fields, and the values make no difference: `"is_error": false` beside `"status": "completed"` breaks the rule just as a contradictory pair would. To report that a tool call ended in an error, an application picks either `is_error: true` or its equivalent, `status: "failed"`. Whichever it picks, the block needs a non-empty text description in `content`.